A solar-quote company runs dozens of Claude workspaces, and its developer wants a pipeline that links a Google Cloud bucket to Anthropic. She can't find an endpoint that returns the infrastructure file.

With customer-owned storage in Enterprise Frontier Safeguards (EFS, beta), which holds Sealed Safety Data in your own bucket, that file comes from the Claude Console even on the Admin API route. The order is: register the bucket by API, download the Terraform file from the Console, apply it, then activate the bucket by API. Registration in Python, using an `org:admin` access token:

```python
client = anthropic.Anthropic()

storage = client.beta.organization.external_storage.create(
    display_name="Claude retention",
    provider_config={
        "type": "gcp",
        "project_number": "123456789012",
        "bucket_name": "acme-claude-retention",
        "region": "us-east5",
    },
)
```

This creates only Anthropic's record of the bucket, nothing in Google Cloud. Working in the Console alone, she would download the file, apply it, and test the result.